The `system` parameter carries the system prompt, the instructions that frame a Claude API request, in the Anthropic Python SDK. It is passed to `client.messages.create` at the top level, as a sibling of `model`, `max_tokens` and `messages`. Below, it describes a coding assistant while the user's question stays in `messages`.

```python
response = client.messages.create(
    model="claude-opus-5-6",
    max_tokens=16000,
    system="You are a helpful coding assistant. Always provide examples in Python.",
    messages=[{"role": "user", "content": "How do I read a JSON file?"}]
)
```